**Several of our agents call the same internal MCP server. How can that server tell, verifiably, which agent is making a call? We run Claude Managed Agents self-hosted.**

Use agent tokens. With this optional feature, a short-lived, signed token is sent with an agent's MCP calls, and the receiver can use it to verify which agent is calling.

Agent tokens exist only on self-hosted Claude Managed Agents. Your server acts as its own token issuer and signs a token for each agent. This is also the replacement for workload authorization grants that Anthropic signs, which aren't available on a self-hosted server.